A project manager at an events company is scoping a mobile app with built-in video sessions. She has budgeted only for a mobile developer and wants to check whether anything else must exist before the work can succeed.

The Flutter setup guide in the Zoom plugin, a partner-built Claude plugin in Anthropic's knowledge-work-plugins GitHub repository, lists three core prerequisites for a Zoom Video SDK app in Flutter. The first is a Flutter and Dart toolchain compatible with the wrapper version, the wrapper being the `flutter_zoom_videosdk` package. The second is iOS/Android native setup aligned with what the package expects. The third is a backend service that generates Video SDK JWTs (JSON Web Tokens).

The third item changes her plan, since it is server work outside the mobile app. It matches the guide's security rules, which keep the SDK secret out of the app bundle and have short-lived session tokens issued server-side.